**Questions and Answers: Claude Academy's "AI in Career Planning" Lesson**

*What will I be able to do after this lesson?*
The lesson, which belongs to the AI Fluency for Students course, names four outcomes. You will build a strategic approach to career development that uses AI appropriately. You will practice interview skills with AI as your coach, and you will create application materials that are authentic and still carry your unique voice. You will also apply AI thoughtfully across career exploration, skill building, job searching and job application support.

*Can I have an AI write my resume and cover letter?*
AI support for applications is part of the lesson, but generic AI-generated resumes and cover letters are described as easily spotted and ineffective. Employers recognize them immediately. Whatever help you use, the way you represent yourself has to remain authentic.

*Is skill with AI worth showing to employers?*
Yes. The lesson counts AI Fluency, the subject of the course, as a valuable career skill to develop and to showcase.

*What does the career exploration and self-discovery exercise involve?*
It is a conversation in four stages. You set up the conversation, gather information with the AI, reflect on yourself with the AI's guidance, and finish by creating a career map, which records potential paths, roles of interest and skill gaps.

*Do I have to use Claude?*
No. The exercise can be done with Claude or with another AI of your choice.

*How long does the exercise take?*
The estimate is 15 minutes. That figure is a guideline only, and students are told they need not rush.